# Troubleshooting a custom OpenTelemetry collector for Claude for M365

These entries cover the Claude add-ins for Excel, PowerPoint, Word, and Outlook when they export to your own collector, an option for Claude Enterprise organizations and for direct-provider deployments on Amazon Bedrock, Google Cloud Vertex AI, Microsoft Foundry, or an LLM gateway.

**Nothing arrives, and the receiver speaks gRPC.** The add-in supports only OTLP/HTTP, because Office WebView constraints exclude gRPC. Spans go to `{your_url}/v1/traces`, and log records go to `{your_url}/v1/logs`.

**The browser rejects the exports as cross-origin requests.** Each user's task pane, served from `https://pivot.claude.ai`, posts straight to the collector. Check three things:

- The `OPTIONS` preflight response has an `Access-Control-Allow-Origin` that covers `https://pivot.claude.ai`.
- Its `Access-Control-Allow-Headers` covers `Content-Type` and every header you configured, such as `Authorization`.
- The `POST` response carries the same `Access-Control-Allow-Origin` header.

**Traces arrive, but no metrics do.** This is expected. Counters in the `office_agent.*` namespace route to Anthropic only. Token usage is the one counter that also shows up in spans, as the span event `office_agent.token.usage`.

**Log records arrive although traces are turned off.** A collector delivered by an administrator-managed settings document, such as the one Claude for Government delivers, receives spans only while traces are on. It can still receive log records for prompts, model calls, and tool calls. It also receives the add-in's own diagnostic log records, which every custom collector gets at `{your_url}/v1/logs` however it is configured.

**Some log records have no `event.name`.** Those are the diagnostic records, sent when the add-in logs a warning or an error. Records such as `office_agent.user_prompt` and `office_agent.tool_result` do carry `event.name`.